**Does a dream show up on the bill as its own product, or does the `model` I pass decide the charge?**

The model decides it. In Claude Managed Agents, a dream is an asynchronous job, in research preview, that reads a memory store plus past session transcripts and writes a reorganized store. You pay for its tokens at the standard API rates of the model you selected when creating it. The dream resource's `usage` field (`Usage` in the C# and Go SDKs) carries the exact totals. In Python:

```python
dream = client.beta.dreams.retrieve(dream.id)
print(dream.usage.input_tokens)
```

Expect `usage` to change while the dream is `running`. After a cancellation it might keep updating for a few seconds, so poll until it stabilizes if you want the final count.